Zero data retention (ZDR) is not available for Claude Managed Agents, which is in beta. The one exception is self-hosted Managed Agents under Legacy ZDR. Sessions in Managed Agents are stateful resources, and a session's transcript persists until you delete it. Removing a transcript therefore takes a deletion on your part.